**ELA exit ticket formats by grade band**

The ELA reference in Anthropic's `k12-lesson-plan-creation` skill sets the format of the exit ticket, the final phase of a lesson, according to grade band and lesson type. K-2 phonics lessons end with word-reading plus word-spelling. K-2 comprehension lessons end with an oral or simple written check. Grades 3-12 use a text-dependent question that requires evidence. Grades 6-12 have an alternative: a self-assessment in which students return to the quick-write from the Launch, the opening phase of the lesson.